Priya's ticketing server checks once whether Claude can show questions to the person, stores the answer, and reuses it for every later tool call. Some of those calls then ask when they shouldn't.

Her server uses elicitation, the Model Context Protocol (MCP) feature for asking the person for input through a form or a link. On specification version 2026-07-28, Claude states on each call which kinds of request it can take, in this field:

```
params._meta["io.modelcontextprotocol/clientCapabilities"]
```

Priya should read it on every `tools/call`, because it can change from one call to the next. When a call declares no `elicitation`, her server shouldn't ask. It should return an ordinary result that says what's missing, such as the ticket's priority. The capability tells her when not to ask, and a declared capability doesn't promise that a person sees the request.